Setup for Claude for Foundation Models, the beta Swift package linking Claude with Apple's Foundation Models framework, has three steps. First, declare the package in `Package.swift`, or enter its repository URL in Xcode under **File** > **Add Package Dependencies…**:

```swift
dependencies: [
  .package(url: "https://github.com/anthropics/ClaudeForFoundationModels.git", from: "0.1.0")
]
```

Second, list `ClaudeForFoundationModels` among your target's dependencies. Third, import it next to Apple's framework:

```swift
import FoundationModels
import ClaudeForFoundationModels
```